**System message after a tool result: passing along a user's follow-up**

A system message placed after the next tool result is the Claude Messages API pattern for relaying something that the user typed while tools were still running. On models such as Claude Opus 5.6, this `role: "system"` entry in `messages` lets Claude fold the new input into the work under way, where it might otherwise treat the input as a fresh request and switch to it. Two models take a different placement. On Claude Sonnet 5.5 and Claude Haiku 5.5, append the user's words as a `text` block following the last `tool_result` in the same `user` message.